Researchers "can access frontier scientific AI in natural language, moving faster from hypothesis to breakthrough," according to a listing in the Claude marketplace. The scientific AI meant there is a set of Large Quantitative Models (LQMs), which join machine learning to physics-based simulation and can now be reached by way of large language models. The plugin that offers this access in Claude is SandboxAQ, and the models are SandboxAQ's own.